Tool implementations and the agent loop are two of the parts of a sandboxed environment for Claude's computer use tool. Tool implementations are integration code: they take an abstract request from Claude, such as "move mouse" or "take screenshot", and translate it into an actual operation in the virtual environment. The agent loop is a program that handles communication in both directions, sending Claude's actions to the environment and returning results such as screenshots and command outputs.